**My team has piled up a lot of Alteryx work over the years, and I'd hate to rebuild something we already have. I gather the Alteryx plugin for Claude has a skill for checking what's there before building anything. Is that correct?**

Yes. That skill is alteryx-asset-discovery, one of three in the Alteryx plugin listed in the Claude plugin marketplace on claude.com. Its stated job is to find and verify existing Alteryx assets and datasets before a solution is designed or built, so it comes ahead of the construction work.

The listing says to use it when a request depends on knowing what already exists, and it gives locating workflows, macros or data as examples. Your situation fits that description. Verification is part of the skill's job along with the search itself. Building or editing a workflow belongs to a different skill, alteryx-designer.